**Keeping a stopped workflow's results after exiting Claude Code**

To reuse the work of a dynamic workflow run that ended when Claude Code exited, return to the original session instead of opening a new one. In a fresh session Claude finds no previous run and begins the subagent-orchestrating script from the start. The saved results live in the old session's directory under `~/.claude/projects/`. This situation arises after picking `Exit and stop tasks`, or when you had no `Move to background and exit` choice. Reopen that session with the command below, then request a relaunch:

```bash
claude --resume
```